At a company that sells warehouse inventory software, an engineer who is an Admin in both the Claude Console and the company's claude.ai Team organization wants to send the connector for review. He needs to know whether his account has enough access.

It does not. For sign-up from your connector, the beta feature that offers **Continue with Claude** to people adding a connector, finding the connector in the Console and requesting its review takes a single Claude account holding two roles:

- **Console organization:** the Admin role.
- **The claude.ai organization that owns the listing:** a role that manages the listing.

The Admin role in claude.ai can't manage listings, and a custom role might not work. On a Team or Enterprise plan the account should be an Owner or Primary owner. The warehouse team therefore needs an Owner or Primary owner who is also a Console Admin.